Storing content in the prompt cache costs more than sending it as ordinary input, and reading it back costs much less. Take 200,000 tokens on Claude Opus 4.7. As base input at $5 per million tokens (MTok) they cost $1.00. Written at $6.25 / MTok they cost $1.25, which is the 5-minute cache write, and at $10 / MTok they cost $2.00, the 1-hour cache write. At $0.50 / MTok, 10% of this model's base input price, they cost $0.10, the cache read.